**Why GitHub write actions started asking for approval**

After an update, a game studio's QA lead finds that Claude Desktop asks for approval every time it files an issue or replies on a pull request.

This came with v3.6556.1 (2026-10-22) for third-party deployments. The built-in GitHub connector was changed to ask before every call of `issue_write`, `sub_issue_write`, `pull_request_review_write`, `add_reply_to_pull_request_comment` and five write tools that `toolsets` can enable. In that release, an administrator could still allow them with a `toolPolicy` key naming the exact tool, or with `"*"`.

`actions_run_trigger` was treated more strictly: it asks before every call whatever `toolPolicy` says, although `toolPolicy` can still block it. A later release made `pull_request_review_write` ask even when `toolPolicy` allows it. For issue filing, the QA lead's administrator can allow `issue_write` by its exact name.